**Decision guide: can an existing Claude token count be reused for another model?**

The Claude token counting endpoint applies the tokenizer (the scheme that turns text into tokens) of whichever `model` the request names. A stored count therefore belongs to a tokenizer, and whether it carries over depends on where a workload starts and where it is going.

| Move | Reuse the count? | Reason |
| --- | --- | --- |
| Among Claude Fable 5.2, Mythos 5.2, Fable 5.1, Mythos 5.1, Fable 5 and Mythos 5 | Yes | All six share the tokenizer introduced with Claude Opus 4.7, so a prompt counts the same on each. |
| From a model before Claude Opus 4.7 to any of those six | No | The prompt counts roughly 30 percent higher on the new model. |

**If the goal is a cost estimate or a context window check:** recount with the ID of the destination model, for example `"claude-fable-5-2"`. Usage and billing on the six Fable and Mythos models reflect the newer tokenizer's counts, so figures measured on the older model are unsuitable for either purpose.

**If the goal is to learn how large the change is:** send the identical request to the endpoint twice, first with the model in use today and then with the planned one, and compare the two `input_tokens` values.

**If multiplying old counts by 1.3 looks tempting:** the 30 percent figure is approximate, and the exact increase depends on the content of the prompt. A measurement on the workload's own prompts replaces that guess.